Marcus inherited a real-estate app in which agents hold virtual showings. A ticket says "Zoom is broken," and he can't yet tell whether the meeting runs inside the app or the app merely has a link to it.

That distinction is the first check in the Meeting SDK React Native preflight runbook, part of the Zoom plugin for Claude. The runbook asks him to confirm that the integration is a Meeting SDK embed path for React Native, and that it is not only a REST `join_url`. He reads the code to see which of the two his app uses before going further.

If it is an embed, one more caution applies. The runbook groups React Native with Web and Electron as wrapper platforms, and says these require extra runtime and bridge checks. Marcus adds those checks to his plan.